**Q: I'm about to paste a "no commentary between tool calls" line into the system prompt of all our Claude API agents. They run on different models. Same effect everywhere?**

Don't assume so. Some Claude models write progress updates, and on those models the notes between tool calls come back as thinking blocks. The thing you're telling the agent to drop therefore takes a different form depending on the model.

Anthropic's thinking documentation lists which models write progress updates. Check it, and read the migration guidance for each target model before adding the instruction. Then test each agent on its eval, since commentary can help keep a model on track on long tasks and removing it can lower quality.